The Calendly listing in the Claude marketplace includes six tools for meetings and their invitees, all under the `meetings-` prefix:

```
meetings-list_events
meetings-get_event
meetings-cancel_event
meetings-create_invitee
meetings-list_event_invitees
meetings-get_event_invitee
```

The first three names refer to events, with list, get and cancel actions. The last three refer to invitees, with create, list and get actions. Calendly's description says users can book meetings in Claude through simple conversations.